Claude's memory is designed to focus on work-related topics, with the aim of making Claude a more effective collaborator. This affects memory imports from other AI providers: Claude may not retain imported personal details that are unrelated to work. Specific information can still be added through the "Tell Claude what to change" box in Claude's memory settings or by asking Claude in chat.